A finished outcome evaluation cycle in the Claude Managed Agents beta is not always the last one. An outcome is what the agent has been given to work toward, and its evaluation stops on any of four terminal results: `interrupted`, `failed`, `max_iterations_reached` or `satisfied`. The result `needs_revision` means another cycle is coming. Each completed cycle is reported by `span.outcome_evaluation_end`. Before that, `span.outcome_evaluation_start` announces that evaluation has begun, and heartbeats during the evaluation arrive as `span.outcome_evaluation_ongoing`.